Hannah administers developer tools at a manufacturer whose repositories live on GitHub Enterprise Cloud with data residency, under a `ghe.com` address. A sister division runs GitHub Enterprise Server. Both groups want Claude to comment on their pull requests, and she isn't sure that either setup qualifies.

Both do. Code Review, the pull request review feature for Claude Team and Enterprise plans, supports repositories hosted on GitHub, and that includes GitHub Enterprise Server as well as GitHub Enterprise Cloud with data residency.

The data residency case has a specific route. An Owner of the Claude organization follows the GitHub Enterprise Server admin setup and enters the enterprise's `ghe.com` hostname there. If Hannah isn't an Owner, she should pass that hostname to someone who is and ask them to complete the step.